**I can see my claude.ai connector's tools in Claude Code, which surely means its skills should be there too. Why are there none?**

Visible tools don't guarantee skills. Start with your Claude Code version. If it's earlier than v2.1.347 and a claude.ai connector lists tools without skills, update to v2.1.347 or later from the latest release channel.

When the version isn't the explanation, and a connector or another MCP (Model Context Protocol) server still shows tools only, ask its provider whether it serves skills to Claude Code. Anthropic also keeps skills turned off for some connectors, which can account for a connector that lists tools and no skills.